A request inside a Message Batch, the group of Messages API requests that the Claude API's Message Batches API processes asynchronously, has a short list of restrictions. It can't set `stream`, `speed` or `fallbacks`, and it can't set `max_tokens: 0`. Async tools are excluded too, which means the wait tool and the `status` field on a `tool_result`.